The Intuit QuickBooks Plugin for Claude lets users add customers and products and then generate and send payment links and reminders. Its listing on claude.com attaches a condition to this work: it is done "always with a clear preview and your confirmation before anything goes out." The user therefore sees a link or reminder and approves it before it is sent.